Whether an analysis system's outputs carry identifiable private information is something Anthropic has checked in three ways: by testing, by auditing and by benchmarking, all conducted extensively. The system under examination was Clio, and the claim being validated was that its outputs hold no such information when it runs for research or to analyze product usage in aggregate. Results from the separate safety-focused version of Clio can be linked back to individual accounts.